**Why a role or seat tier change may not last**

Suppose an owner in Claude for Government sets a user to **Unassigned** on the **Users** page and later finds that person on a seat tier again, or changes someone's role and sees it revert. If the organization's directory provisions that user, this is a possible outcome, because a manually chosen role or seat tier is not final for such accounts. The mechanism that can replace it is directory provisioning.